**Briefing: whose voices are in the Marketing Brain plugin**

Marketing Brain - SaaS, eCommerce & Sales is a plugin in the Claude marketplace on claude.com. Its publisher is Poptin, whose listing opens with the line "Marketing expertise at your fingertips." The three fields in the name are SaaS (software as a service), eCommerce (selling online) and sales.

**The perspectives.** The plugin supplies two founder perspectives. Both are simulated by AI, and Poptin describes them as inspired by the public work of two named people, Tomer Aharon and Gal Dubinski.

**The condition attached to them.** Poptin's listing ends with a short disclaimer: "The founders don’t participate." A perspective inspired by Aharon's or Dubinski's public work is therefore an AI simulation. It is not a reply from either person, and someone passing it on to a colleague should describe it as simulated.

**The stated result.** Poptin says that a user of Marketing Brain leaves with three things:

1. One priority.
2. What to skip.
3. A test that the user can measure.

The numbers differ at the two ends: there are two simulated viewpoints, while the promised priority is a single one. That promise is the publisher's own description of the plugin, given in its marketplace listing.